Five times the usage of Claude Pro, every 5 hours and every week, comes with the Claude Max plan, along with higher output limits and early access to advanced features. Scientists who want everyday access to life sciences plugins and skills, research, Claude Code, life sciences guides and docs, and creation of docs, slides, spreadsheets and PDFs get these in Pro, and Max includes them too. Anthropic's life sciences page notes that both plans carry usage limits and that Anthropic may change prices and plans at its discretion.